`user.email`, `user.account_uuid`, `user.bucket`, `organization.id`, `org.rate_limit_tier` and `org.type` are the identity attributes on `agent.query`, the root span Office agents send to a custom OpenTelemetry collector for each turn. `user.bucket` is a deterministic hash bucket, computed as SHA-256 of the email, mod 30. `org.rate_limit_tier` is the Claude subscription tier, and `org.type` is the Claude organization type. All six are claude.ai-only: they need a Claude account sign-in and are absent on Amazon Bedrock, Google Vertex AI and gateway deployments.